**`/schedule` in Cowork (Claude Desktop)**

`/schedule` was removed from Cowork's slash menu in Claude Desktop v3.6556.1 (2026-10-22). The text still does something when typed by hand: the release changed it to fill in a request to schedule the task. That matches what the Schedule button in Cowork does.